**Q: I'm new to memory in Claude Managed Agents and keep seeing IDs like `memstore_`, `mem_` and `memver_`. How do these relate?**

They are the three levels of the object model for memory stores, which are in public beta. Each level sits inside the one above it.

- A memory store (`memstore_...`) is scoped to a workspace. It is the persistent collection that you attach to sessions through `resources[]`.
- A memory (`mem_...`) is scoped to a store. It is one text file addressed by a `path`.
- A memory version (`memver_...`) is scoped to a memory. It is an immutable snapshot produced by each mutation.

For example, a store named "User Preferences" might hold a memory at `/formatting_standards.md`, and that memory gains a new version each time it changes.